A clinical development manager at a small biotech needs a first draft of a study plan, and her colleague down the hall is assembling the filing for another program. Both spend long hours checking their documents against agency guidance.

Anthropic describes Claude as helping with each job. For clinical trial protocols, Anthropic says Claude researches FDA guidances, analyzes comparable trials on ClinicalTrials.gov and generates structured protocol drafts. These drafts are ready for review with biostatisticians and regulatory affairs, so the manager's next step is that review. For regulatory affairs, Anthropic says Claude compiles structured submissions from clinical and preclinical data, with automatic cross-referencing against FDA guidance. Claude also flags gaps in the regulatory package before anything ships, which gives her colleague missing items to address ahead of filing.